Lines of installer output scroll past a graduate student, and she can't tell whether her Agent Battle installation worked. The `/cwc-setup` command of this Minecraft workshop on Claude Managed Agents (repository anthropics/cwc-workshops) spells out how Claude should decide. Claude runs the setup script and captures everything it prints:

```bash
./setup.sh 2>&1
```

Output that ends with the boxed `OPEN THIS IN YOUR BROWSER` block means success. A `✗`, printed by a `die()` line, means failure, and Claude is to match that error against the playbook in CLAUDE.md and fix it.

Running the script again is fine because `setup.sh` is idempotent, so the instructions have Claude re-run it after each fix until `▸ ready` appears. If an error turns up that the playbook doesn't cover, Claude is told to explain what it sees and ask the student whether she wants it to dig in.